Writers, letterers, and marketers at a comic book publisher all ask Claude about character continuity, each in different Slack channels. The developer wants one change that covers the whole company.

A Claude Tag Bundle, which is a named set of access for Claude, can hold the continuity repository and be attached to the workspace. The Claude Tag API is in beta for Claude Enterprise organizations only. The developer gets the workspace's `slws_` ID from List Slack Workspaces and sends it in Python as a Slack workspace target:

```python
client = anthropic.Anthropic()

target = client.beta.organization.claude_tag.bundles.targets.create(
    "capp_011CZkZjLP1cWxj5EtMmdgbq",
    target={
        "type": "slack_workspace",
        "slack_workspace_id": "slws_011CZkZnWa7xPc3uJfZe5LgT",
    },
)
```

The Bundle then reaches the workspace's channels as well, public ones included. That's acceptable for published storylines. A sensitive Bundle, such as one with next year's scripts, should go only on private channels.